# Migration notes: taking memory stores from cloud to self-hosted environments

Moving Claude Managed Agents (beta) sessions from a cloud environment to a self-hosted one shifts the handling of memory stores to your worker. Much of the surrounding behavior carries over.

## What stays the same

- **Attachment.** Stores are still listed in `resources` (C#, Go: `Resources`) at session creation, up to 8 per session.
- **Location.** After claiming a work item, the worker downloads each store to its `mount_path` (Java, PHP: `mountPath`; C#, Go: `MountPath`). That is the `/mnt/memory/` directory a cloud session would use, for example `/mnt/memory/user-preferences/` for a store named "User Preferences". The system prompt describes it to the agent.
- **Oversight.** Memory versions and redaction work as before, and so does viewing or editing memories in the Claude Console. Memory reads and writes show up in the event stream as ordinary tool events.

## What you now account for

- **Upload timing.** The agent reaches memories through the same file tools it uses in the working directory, but `write` and `edit` modify the local copy alone. The store receives the change at the worker's next sync. An SDK worker (`EnvironmentWorker`) additionally uploads when the session goes idle.
- **Concurrency.** A store maps to one path, so two sessions cannot mount it on one filesystem simultaneously. Sessions that share a store and overlap in time each need a filesystem of their own. Running one sandbox per session provides that automatically, and a single host can carry many of those sandboxes.
- **The work item's secret.** If your code launches the worker, forward the work item's `secret` (C#, Go: `Secret`) to it. With memory support enabled, a work item lacking the secret for a session with attached stores fails. It does not continue without memory.